**Q: Claude Mythos Preview shows up as supported for the advisor, so pairing it with a Claude Haiku 4.5 executor should be fine, right?**

No. Being a supported model for the beta advisor tool is different from being an accepted advisor for a particular executor, the model that carries out the task and asks for guidance. Claude Mythos Preview (`claude-mythos-preview`) isn't among the advisors that Claude Haiku 4.5 accepts. The Mythos advisors it does accept are Claude Mythos 5.2, 5.1 and 5. An invalid pair gets a `400 invalid_request_error` that names the pair.

Platform matters too. Claude Mythos Preview is listed for the advisor on the Claude API, for both the Messages API and Claude Managed Agents, but it is absent from the Claude Platform on AWS list.